**Global-MMLU ranges by Claude model**

Across 14 non-English languages, zero-shot Global-MMLU scores, each a percentage of the same model's English score, span these ranges:

- Claude Fable 5.2: 98.5% to 99.8%
- Claude Opus 5.6: 97.2% to 99.6%
- Claude Sonnet 5.6: 95.0% to 99.2%
- Claude Haiku 5.5: 87.0% to 98.1%

Yoruba supplies the low end every time. Spanish supplies the high end, tied with Brazilian Portuguese on Claude Haiku 5.5. The ranges do not rank the models against each other.